The CoCounsel Legal plugin for Claude expects research questions written in natural language. Boolean search queries are on its README's list of things not to use it for. One of the README's own examples shows the expected style: "Research how California courts have treated non-compete agreements for executive employees since 2020."